**Which tokens the Anthropic API accepts directly**

Some tokens issued for runners (pods, VMs, or containers that take sessions) and for sessions (the Claude Code processes that do the work) are accepted by the Anthropic API directly. Where Claude Code runs behind a self-hosted Agent Proxy, the proxy is the part that keeps them, and it keeps them in memory. Tokens of this kind are called Anthropic tokens.